Task budgets, a Claude Platform feature in beta, let a developer hand a Claude model an explicit budget. They work only on a model that supports them, so support should be confirmed first. They are separate from context awareness, the automatic tracking of remaining context window that the Claude API provides solely for Claude Sonnet 4.5 and Claude Haiku 4.5.